**Q: Can I count on Claude Code sending my MessageDisplay hook one paragraph per call?**

No. In interactive sessions, Claude Code calls a MessageDisplay hook once for each batch of newly completed lines as an assistant message streams, and the batch boundaries depend on how the text happens to stream. A script shouldn't expect lines to be grouped in any particular way.

Track progress with two input fields instead. `index` is the zero-based position of the batch within the message, so the first call has `index` set to `0`. `final` is `true` on the message's last batch, and each message has exactly one final batch. In non-interactive runs such as `claude -p` and Agent SDK queries, a single call per message arrives with `index` `0` and `final` `true`.